The `claims` subagent in the support-desk example of anthropics/single-agent-loop-kit has the planted verdict `keep`. It is run by the insurer rather than by Tamberwick Home, the made-up company behind the example, as shown in `app/subagents.py` and `app/prompts/claims.md`. The claim record has to be the customer's own conversation with it, and it talks to the customer over several turns.